**Q: Which thread errors does the SDK helper recover from by itself? Trying to decide what to catch.**

Three of them. The Anthropic SDK helper for message threads (Messages API, beta) responds to `thread_not_found`, `thread_already_continued` and `thread_continue_in_flight` by replaying: it sends the full conversation that it holds in memory in a new create request. It does this once per failure rather than in a retry loop.

`thread_not_found` is worth expecting, because threads are best-effort and expire 5 minutes after their last request. Other errors are treated differently. By default, `thread_fingerprint_mismatch` and `thread_unsupported_request` reach your code, so handle those yourself. The helper also doesn't retry a dropped stream; call its send method with no messages to re-send the interrupted turn.